An application may send some Claude requests at fast speed and others at standard speed, for instance when it retries without `speed: "fast"` after a rate limit error. Both kinds of request reach one Messages API endpoint, and fast mode differs only in using quicker inference. For that reason the speed setting has no bearing on whether zero data retention (ZDR) applies. Keep one exception in mind: restrictions on fast mode's ZDR eligibility apply to Covered Models.